Medium severity in Claude Security applies to a finding that has limited impact, for example a small amount of non-sensitive data, and one realistic precondition such as a login. A typical example is SQL injection behind a login that exposes only a few non-sensitive fields. Claude Security, which watches codebases for vulnerabilities, is available in beta for users on Enterprise plans.